**`user_profile_id` and tamper detection**

`user_profile_id` is the optional field of leaf version `0x02` in the Access Transparency transparency log, a beta feature of the Claude Compliance API that commits each event as a hashed leaf. Optional fields are covered by verification. If one is removed from, added to, or changed in the event that the Activity Feed serves, the event fails verification on any verifier that rebuilds a leaf version containing that field. The outcome is the same whichever leaf the log holds for the event.